**Q: I just set up the Chat SDK × Claude Managed Agents quickstart (`managed-agents/chat-sdk` in anthropics/claude-quickstarts) and literally every call comes back `404 not found`. What did I break?**

Probably nothing in your code. When every request fails with a generic `404 not found`, starting with the very first one, the likely cause is that your org has no Managed Agents access at all. The Anthropic SDK sends the `managed-agents-2026-04-01` beta header on every call. Switch to an org that has access.

Don't confuse it with `400 Invalid agent ID`, which is a local configuration slip: your `.env` file still holds the `agent_...` placeholder. Re-paste the ID that `npm run setup` printed.